**`ElicitRequest` (MCP schema 2026-07-28)**

`ElicitRequest` is a request from a Model Context Protocol (MCP) server to elicit additional information from the user via the client. Its `method` is always `"elicitation/create"`. Its `params` have the type `ElicitRequestParams`, a union of `ElicitRequestFormParams` and `ElicitRequestURLParams`, so any given request carries one of those two parameter shapes.

```ts
interface ElicitRequest {
  method: "elicitation/create";
  params: ElicitRequestParams;
}

type ElicitRequestParams = ElicitRequestFormParams | ElicitRequestURLParams;
```